A developer testing a new agent on Claude Managed Agents may want to see the session's progress while it is still running. Console offers that view at an address built from the workspace slug and the session ID, which Python code can print once the session exists:

```python
print(f"https://platform.claude.com/workspaces/default/agents/sessions/{session.id}")
```

The `default` segment in this Console URL has to be replaced with the slug of the workspace in use.